For long-running agentic coding and knowledge work at $4 / $20 USD per million tokens (MTok), the model is Claude Opus 5.5, requested as `claude-opus-5-5`. That price is lower than the $5 / $25 USD of Claude Opus 5. Released on September 22, 2026, the model offers a context window of 1M tokens and can output up to 128k tokens. Adaptive thinking is always on for Claude Opus 5.5.